Porting an application from the first-party `Anthropic()` client to Anthropic's AWS-based service leaves the request code alone. Calls to `client.messages.create(...)` keep their shape, the beta `client.beta.sessions.*` methods are invoked as before, and a model string like `claude-opus-5-6` remains free of any provider prefix. The edit is confined to construction, for instance writing `AnthropicAWS()` in Python, which yields a client for Claude Platform on AWS.